# Decision guide: when an scVI or scANVI integration goes wrong

scVI (unsupervised) and scANVI (semi-supervised, with cell type labels) correct batch effects in single-cell RNA-seq data. The causes and remedies below are those listed by the scvi-tools skill in Anthropic's bio-research plugin, arranged by the point at which the problem appears.

**Did the run stop with a memory error?** The listed cause is too many cells. Lower `batch_size` and use a GPU.

**Is the loss NaN?** Bad data is the listed cause. Look for cells or genes whose values are all zero.

**Does training diverge?** The learning rate is too high. Reduce it and increase `batch_size`. This advice moves `batch_size` in the opposite direction from the memory remedy, so the symptom decides which change applies.

**Unsure whether training went well?** Plot `model.history["elbo_train"]` and `model.history["elbo_validation"]` against epoch. The expected picture is convergence without overfitting.

```python
import matplotlib.pyplot as plt

fig, ax = plt.subplots()
ax.plot(model.history["elbo_train"], label="Train")
ax.plot(model.history["elbo_validation"], label="Validation")
```

**Do the batches stay apart after training?** The skill attributes this to too few shared genes. Select more highly variable genes and check how far the datasets' genes overlap.

**Has the correction gone too far?** Over-correction is put down to biological variation being removed. Switch to scANVI and give it labels.